**Q: I keep seeing "Claude Sonnet 5.5" mentioned next to Opus 5.5. Where does it fit in Anthropic's lineup?**

Claude Sonnet 5.5 is the second model in Anthropic's Claude 5.5 family. Anthropic positions it as a complement to Claude Opus 5.5, and the two points of contrast it names are speed and cost: Sonnet 5.5 is the faster, lower-cost model of the pair. Its price is $2 / $10 per million tokens. The work that Anthropic says Claude Sonnet 5.5 does best is well-scoped everyday tasks, fixing bugs, and polished documents, slides, and spreadsheets.